Before any content moves from an external system into a Zoom Virtual Agent knowledge base, two things are settled. First comes the sync mode, which weighs a custom API connector against sitemap, link-discovery or manual URLs. After that, a server-to-server (S2S) OAuth app is set up with the scopes it requires. These are steps one and two of the Virtual Agent Knowledge Base Sync Pipeline, a use case in the partner-built Zoom plugin for Claude in the anthropics/knowledge-work-plugins repository.